**`{"body": false}` worked on one vault credential and returned 400 on another. Same update, different result?**

The two credentials most likely started from different states. In Claude Managed Agents (beta), `injection_location` on an `environment_variable` credential says whether the secret is substituted into request headers (`header`), the request body (`body`), or both. An update merges field by field, so `{"body": false}` switches off the body and leaves `header` at whatever it was.

If `header` was `true`, the result is a header-only credential and the update succeeds. If `header` was already `false`, the merge would leave nothing enabled, and every credential needs at least one location. Any create or update that would disable both returns a 400. To move a body-only credential to headers, enable `header` as well:

```json
{"injection_location": {"header": true, "body": false}}
```